**Worked Example: Reading the Time-Savings Figures in IDC's Claude Code Study**

The IDC Business Value Solution Brief for Claude Code, a study of four U.S. organizations that Anthropic sponsored, reports time savings as a percentage, as hours, and as dollars. The steps below take these figures in order.

*Step 1: Start with the percentage.* According to IDC, software engineering teams using Claude Code reported an average time saving of 46.7% across the four organizations.

*Step 2: Convert it to hours.* Applied to a 40-hour week, 46.7% works out as 40 × 0.467 = 18.68, which rounds to the 18.7 hours of capacity per developer that the study gives.

*Step 3: Locate the hours.* The study reports the savings as spread across the software development life cycle. Time was freed on tasks such as repetitive coding, design, debugging, and testing, and developers spent less of it on boilerplate.

*Step 4: Attach a value.* IDC estimates that the saved time is worth $49.6 million in developer staff-time value per organization per year. That estimate rests on an average of 1,063 developers per organization.

*Step 5: Substitute local data.* Anthropic suggested that organizations test these assumptions against their own numbers. It pointed to the Claude Code analytics dashboard and its Value tab, to contribution metrics (in beta), and to smart reports, which are for eligible Claude Enterprise customers.